"Can we drop the engineer's sign-off now?" asks the operations lead at a marina, whose Claude API tool summarizes hull surveys before boats go back in the water. The developer has added quote extraction, citations and permission to say "I don't know", and nobody has spotted an error in a month.

The sign-off should stay. Even the most advanced language models, Claude among them, can sometimes hallucinate: they produce text that is factually incorrect or that conflicts with the context they were given. The safeguards already in the tool cut this down significantly, yet none of them eliminates it entirely, alone or together. Critical information always needs validating, most of all when a high-stakes decision depends on it.

In practice, the marina keeps the prompt techniques and also keeps an engineer comparing the summary's structural findings with the original survey before any boat is cleared.